**A slower first start in a fresh environment**

A delay of a few seconds at the start of a first Claude Code run in a clean environment is expected from version 2.1.325, which came out on November 13, 2026. With no account data cached yet, the run holds its first request until that data arrives. The command that got this behavior is `claude -p`.